**Which IAM permissions do reviewers need to read EFS Transcripts and Safety Cases?**

*Amazon S3 bucket, customer-owned storage. Do I have to edit the roles that the setup file created?*

Leave those alone. For Enterprise Frontier Safeguards (EFS, in beta), everything the setup file creates can stay unchanged, and you grant read access in the IAM policies of your own users. Allow three things:

- `s3:GetObject` under `transcripts/`, `review-cases/`, `review-responses/`, `review-summaries/`, and `review-notices/`.
- `s3:ListBucket` on the bucket, with an `s3:prefix` condition that restricts listing to those five prefixes.
- `kms:Decrypt` on the bucket's encryption key.

Keep the S3 grants to exactly those prefixes, and give your users no S3 access to any other prefix in the bucket.